Custom tools divide the work between Claude and your application. You supply the definition, which consists of a name, a description and an input schema. Claude's part is to ask for a call to the tool. Running it and returning the result is left to your code, because Claude does not execute a custom tool itself.